An administrator at a university may look for data exports, an audit log or thumbs feedback and find that none of them is active. That is the expected starting state in Claude for Education, where Primary Owner Data Exports, Audit Log and Thumbs Feedback are all turned off unless access has been requested from Anthropic support and enabled.